The head of IT at a shipping company is about to approve the replacement of an old booking system. He wants to know how to change direction on the work, who signs off on the evidence, and who handles the vulnerabilities that turned up.

His team uses Anthropic's Code Modernization plugin for Claude Code, whose README suggests an owner for each of the three files involved. `MODERNIZATION_BRIEF.md` goes to the approver, in this case him, and he steers execution by editing it. Editing works because later commands read the brief rather than anyone's conversation. `VERIFICATION.md` goes to two people, the approver and a second engineer, and they sign it. `SECURITY_FINDINGS.md` and the accompanying patch go to a security engineer, who is the person who applies the patch.